`Error: --agents takes a JSON object, or a file path only with --print (-p)` means Claude Code read the `--agents` value as a file path in an interactive session. It is one of the refusals specific to the file form and prints in place of the `Invalid --agents configuration` message. There are two fixes: pass the subagent definitions as inline JSON, or add `-p` so that Claude Code reads them from the file.